Does every token in a pre-send count end up on the bill? Not necessarily. Anthropic may add tokens of its own for system optimizations, and these can appear in the count without being charged, because a Claude API bill reflects only what the developer supplied. The input tokens used at message creation can also land slightly above or below the counted figure. Both caveats apply to the number returned by `messages/count_tokens`, the token counting method.